To see everything that the failing system command reported when Claude Code couldn't launch Claude Desktop on macOS or Windows, repeat the attempt with debug logging enabled and read the debug log. Entering `/debug` followed by `/desktop` does this within a session, and `claude --desktop --debug-file <path>` does it from the shell. Simply getting past the failure takes less: launch the app by hand, then retry `/desktop` or `claude --desktop`. Both approaches address `Couldn't open Claude Desktop`.